**Three numbers for multi-image work: 20, 100 and 600**

Twenty is the number of images that claude.ai accepts in a single turn, and it is also the API threshold above which each image must meet a stricter dimension limit. One hundred is the ceiling per API request when the model has a 200k-token context window. Six hundred is the ceiling per API request for all other models. A job with 150 page images, for example, would need more than one request on a 200k-context model. Together these values are the image count request limits of Claude vision.